**Limits that leave a plugin unreviewed**

Over 5,000 files, more than 40 parts, or a single file with too much text to fit one part will each keep a marketplace plugin from being reviewed by Claude. Repository structure can have the same effect: a submodule, a Git LFS file or any other git filter, names differing only in case, or a symlink that fails to lead straight to one of the plugin's own files. So can a non-text file, unless it is an image, font, document or zip archive of at most 4 KB. These exclusions apply to scan-plugins, the GitHub Action in anthropics/claude-plugins-community.